If the MCP (Model Context Protocol) server that an agent calls authenticates with OAuth, the credential saved for it in a Claude Managed Agents (beta) vault describes the server's address, the current token, the token's expiry and the refresh details. In PHP these are the `auth` array keys `mcp_server_url`, `access_token`, `expires_at` and `refresh`, the last being a nested array. One more key beside them declares the kind of credential: `'type' => 'mcp_oauth'`. The whole array is passed as `auth` to `$client->beta->vaults->credentials->create`.